`gcp_base_url` holds the address of an organization's own gateway or proxy for the Vertex AI direct path of the Claude for M365 add-in. That URL must be on the network allowlist. Connections made while `gcp_base_url` is set do not call the global endpoint `aiplatform.googleapis.com` or the regional endpoint `<region>-aiplatform.googleapis.com`. Google sign-in is the exception to this rerouting, since it still uses `accounts.google.com` and `oauth2.googleapis.com`.